An architecture firm's developer wants Claude to work with a new internal site, so he adds a domain entry to a Claude Tag Bundle. It fails with `403`. Adding a plugin fails too, and both responses carry the code `remote_sessions_not_enabled`. The message follows this pattern, where braces mark the part that varies:

```text
adding {repositories, Plugins, credentials, or domains} through the Claude Tag API is not enabled for this organization
```

The Claude Tag API, in beta for Claude Enterprise organizations only, uses this code when the organization isn't enabled to run Claude's sessions in the cloud. Without that, the organization can't add repositories or plugins. It also can't add or update credentials or domain entries.

He should ask the Anthropic account team what the organization can change.